After the tool-call test passes with no failed call, a Claude Enterprise MCP tunnel host still has two Docker Compose projects, and the original one can go. A single chained command retires the project named in `OLD` and writes the name in `NEW` into `.env`:

```bash
docker compose -p "${OLD:?}" stop tunnel-client && docker compose -p "${OLD:?}" down &&
  sed -i."${NEW:?}" '/^COMPOSE_PROJECT_NAME=/d' .env && rm ".env.$NEW" &&
  printf '\nCOMPOSE_PROJECT_NAME=%s\n' "$NEW" >> .env && unset OLD NEW
```

From then on, a plain `docker compose ps` lists the second project's containers. A stopping tunnel client allows open calls up to 60 seconds to end. This is "Stop the first project", step 5 of the no-gap change.